**What to decide before creating a Claude API federation rule**

A new federation rule has to say whose tokens it accepts (`issuer_id`), which JWT conditions apply (`match`), what it is called (`name`), which scopes it grants (`oauth_scope`) and which identity its tokens act as (`target`). It must also say where it is enabled: give a `workspace_id`, or set `applies_to_all_workspaces` to true and leave the ID out. A free-text `description` of up to 2000 characters and `token_lifetime_seconds` may be added. The optional `attributes` field exists but is not yet supported. These fields form the request body of the Claude API's Create Federation Rule call, `POST /v1/organizations/federation_rules`.